Image input for every model, in direct requests and in agent sessions alike: three platforms share this single availability profile. A product that analyzes scanned forms through the Messages API and also hands images to Claude Managed Agents finds vision available in both places, whichever Claude model it uses, on the Claude API, on Claude Platform on AWS, and on Claude Models on Google Cloud (Anthropic managed).